**Reporting an upstream outage from a Rust MCP tool**

When the weather service behind a tool cannot be reached or answers with an error status, the client should learn that the tool failed. The Rust weather server in the 2026-07-28 Model Context Protocol (MCP) tutorial handles this with a `let ... else` around its request helper, `make_nws_request`, and returns early with a short text message. The value goes through the `Ok` side of `Result<CallToolResult, ErrorData>`, not through `ErrorData`, and the `rmcp` constructor that marks it as a failure is `CallToolResult::error`:

```rust
let Ok(data) = make_nws_request::<AlertsResponse>(&url).await else {
    return Ok(CallToolResult::error(vec![ContentBlock::text(format!(
        "Unable to fetch alerts for {state}."
    ))]));
};
```